Marisol maintains an inventory spreadsheet for the engineering laptops at a logistics firm. After the January rollout she had filled in the column for the desktop app but left the coding agent column blank, and she was about to message a few developers to ask what they were running.

The two columns are linked. Claude Desktop ships with a bundled copy of Claude Code, and the Claude Desktop release notes name the bundled version for the release. Claude Desktop v20.24353.0, released on 2027-01-05, bundled Claude Code version 2.1.359. For every laptop that has v20.24353.0 of Claude Desktop, Marisol can enter 2.1.359 as the bundled Claude Code version. That number describes the copy that came with this particular release of the app, so her sheet should keep the two versions together on the same row.